**Is the cache lifetime all-or-nothing in Claude Code on Claude Platform on AWS?**

*As I understand it, I either keep the 5-minute prompt cache or set `ENABLE_PROMPT_CACHING_1H=1` and get an hour, with nothing in between. I'd like my main chat treated differently from the other requests Claude Code sends. Am I stuck?*

You aren't. Claude Code on Claude Platform on AWS lets you choose the prompt cache TTL, the time a cache entry lasts, yourself. Your main conversation can have one TTL while the requests Claude Code makes outside that conversation have another.

Keep pricing in mind as you decide, since the API bills 1-hour cache writes at a higher rate. Caching itself is enabled automatically on this provider, with 5 minutes as the default TTL.